**What follows a successful served-version change**

A served-version change (`POST /v1/organizations/plugins/{plugin_id}` in the Claude Enterprise Plugins API) has lasting effects once it succeeds. Saves in claude.ai no longer alter the served version. That lasts until someone chooses a version in claude.ai or a publish into the plugin goes through, and in both cases the plugin stays pinned. Any wait is cancelled as well: a version that was waiting for its content scan remains stored, and members get it only if someone chooses it.